Bria AI is a plugin listed in the Claude marketplace on claude.com, at the address claude.com/marketplace/plugins/bria-ai. Its listing carries the label "Anthropic verified", shown directly beneath the plugin's name. Next to that label, the page has a "Plugin source" entry with a link reading "View source".